**The `/author-commerce-evals` command: purpose and structure**

The commerce-builder plugin for Claude Code, published in the GitHub repository anthropics/commerce-agents, includes a command for measuring a shopping agent or a merchant agent. `/author-commerce-evals` produces three things: a runner, a first set of ten eval cases written against the user's own catalog, and a replay gate for CI. It is intended for an agent that already has a working flow but no measurements. The command fixes the order of work. The case shape, the kinds of scorer and the run pattern are defined in the commerce-evals skill.

The argument can be `design`, `author`, `ci`, or the name of a flow or dataset:

```
/author-commerce-evals design
```

With `design`, Claude works through Steps 1 to 4: fix the case schema, build the runner, author the first cases, then run, gate and iterate. `author` covers Step 3 alone and `ci` covers Step 4 alone. When the job is unclear, the command tells Claude to ask.

The runner from Step 2 is a few hundred lines in the project's language. Its parts are written in sequence: a live executor, then scorers (one function for each `expected` field, applied to a recorded outcome), then a judge, and finally replay and baseline.

Step 3 offers twelve case rows for each role, authored with the user against real catalog or listing ids. Ten is the floor, and rows 11 and 12 come after the first ten pass. On the shopping side, row 11 checks that a constraint from turn one still holds, or is superseded, on turn three, and row 12 asks for a plan under a stated budget, with the sum computed and any miss stated. On the merchant side, row 11 checks that the target named on turn one is the one staged on turn three, and row 12 is a multi-listing change within the item cap using one round of reads.